A bootcamp student building his first Zoom chat app has two blank fields in his configuration: one for the page where a user grants permission, and one for the address his server calls to obtain a token. He does not want to guess them.

The second check in the Team Chat preflight runbook, part of the partner-built Zoom plugin in the anthropics/knowledge-work-plugins repository, is to confirm the OAuth endpoints. It lists both:

- Authorize URL: `https://zoom.us/oauth/authorize`
- Token URL: `https://zoom.us/oauth/token`

He enters the first as the authorize URL and the second as the token URL. Anyone with an existing integration can run the same check by comparing the configured values with these two, character by character. The runbook places this step among the quick checks to finish before any deep debugging of a Team Chat integration.